A museum audio-guide chatbot running Claude Mythos 5.1 is about to move from the Claude API to Microsoft Foundry. Today it survives edited conversations through a single request setting, and the developer wonders whether that will carry over.

The setting is `thinking.block_binding.prefix_mismatch_behavior: "drop_block"`, which handles `thinking` blocks that fail the history-editing check, the 400 raised when the system prompt, tools or earlier messages change. It depends on the beta `thinking-binding-controls-2026-08-01`. That beta is available on the Claude API, Claude Platform on AWS, Bedrock and Vertex. On Foundry its availability is unconfirmed.

The check itself applies to every Claude Mythos 5.1 account on Foundry, so the move shouldn't rely on the beta. The other recovery is to strip the named thinking block and all later ones (all of them, if the history has `role: "system"` messages or consecutive same-role messages) and retry once.